A staleness check is a test that a dedicated `edit` tool can apply before writing: has the file changed since Claude last read it? If it has, the tool can reject the write. In an agent built on the Claude API, this is one of the reasons to promote file editing out of bash, because bash cannot enforce that invariant.